Picture a repository of Claude Platform resource files in which every resource kind has a layout of its own, the tool infers which kind each file is, and one file points to another through its path. Add a CI setup for running the tool. These are the traits of `ant apply`, a command in the Anthropic CLI (`ant`).